Some search matches in an `anthropic` Python SDK 0.x to 1.x upgrade land inside JSON strings rather than in plain Python files. Such a string is the source of a cell, and the fix is made in that string without breaking the surrounding JSON. Install commands in cells count as well, so a cell might end up reading:

```
%pip install "anthropic>=1,<2"
```

These rules apply to `.ipynb` notebook files.